**`CLAUDE_CODE_MAX_SUBAGENTS_PER_SESSION`**

`CLAUDE_CODE_MAX_SUBAGENTS_PER_SESSION` overrides the per-session cap on subagent spawns that arrived in Claude Code 2.1.212, released July 17, 2026. The cap defaulted to 200 spawns and existed to stop runaway delegation loops. Running `/clear` reset the budget. The default, written as an explicit override, is:

```bash
CLAUDE_CODE_MAX_SUBAGENTS_PER_SESSION=200
```